Reading through a conversation from his game-master bot, Ravi looks for two tool changes he made while handling one reply: he removed a dice tool and added a map tool. He wants to know where they land.

```ruby
runner.remove_tools(roll_dice)
runner.add_tools(show_map)
```

In the Anthropic Ruby SDK's beta tool runner with `betas: ["inline-tools-2026-09-15"]`, `#add_tools` and `#remove_tools` changes made while handling a message go out together as one `role: :system` message. It comes right after that turn's tool results and keeps the order in which the changes were made, so Ravi's removal precedes his addition. Changes made before the first request follow the initial messages.

A paused turn (`pause_turn`) delays things. That turn is sent back as it came, and the changes go out with the request after that one.